After example.com is opened to curl in the NVIDIA OpenShell demo of anthropics/claude-quickstarts, the agent in the Claude Managed Agents sandbox can fetch `https://example.com` and reports `200`, yet a `POST` to that host gets a 403. The difference comes from the access level written into the endpoint, which admits only `GET`, `HEAD` and `OPTIONS`. That level is `read-only`, the part after the port in the `--add-endpoint` argument of `openshell policy update` (`$sandbox` is the sandbox name):

```sh
openshell policy update "$sandbox" \
  --rule-name example \
  --binary /usr/bin/curl \
  --add-endpoint example.com:443:read-only:rest:enforce
```